Print the CA fingerprint is the procedure that gathers what an Owner needs to check the certificate authorities (CAs) on a Claude Enterprise MCP tunnel. Run it for each install of the tunnel. Stopped installs count, and so do installs that share a cluster or a host. With Helm, use the name and cluster context that belong to that install. With Docker Compose, work from that install's own deployment directory. A host that was added later uses the CA of its first host.